Classic projects are the earlier kind of project, found in claude.ai chat and in Cowork. They group conversations together with reference files, and they have no threads. That sets them apart from the newer Projects in Claude Code, a public beta on Pro, Max, Ultra, Team, and Enterprise plans, where Claude coordinates work by starting a thread for each task.